**When a model's MCP script fails halfway**

Imagine a model-written script that files several tickets through a Model Context Protocol (MCP) server and then dies on an exception it did not catch. The tickets already filed are partial side effects, and reporting them is the model's responsibility. So that the model can see what went wrong and correct itself, the host should return the error as the result of the script. This is how uncaught errors are handled in programmatic tool calling, the MCP pattern also called code mode.